**Q: Does the Claude Approvals check always wait for a classifier to finish? I've seen it go green while one was still running.**

Normally it waits, with exceptions. When an override's `if` in `.claude/approvals.yml` reads a classifier, such as `claude/code_review = pass`, and the run is still going, the **Claude Approvals** check stays in progress.

It can finish early when the approvals already meet every verdict that the rule could still pick, unless the classifier's `tools` list `reviewers`. With a policy file in a subdirectory, list such a classifier only under `advisory`, the rule key that runs classifiers without making the rule depend on their answers.

Reruns are the other case. If you reran one classifier, its earlier answer can count until the new one arrives.